**What counts as "output" for the bash tool**

For the Claude API bash tool (`bash_20250124`), a command's output means both of its streams. The application runs the shell command that Claude requested, collects stdout (standard output) and stderr (standard error), and returns the two together in the `tool_result` block, which is the block that carries results back to Claude. A `tool_result` containing stdout alone is incomplete, since anything the command wrote to stderr would be missing from it.